**Allowing only Claude for Intune on mobile**

Suppose the Owner of an Enterprise organization has Claude for Intune set up and wants it to be the only Claude mobile app that members can use to reach the organization. That outcome is available for iOS, and it depends on the Enterprise plan having set up Claude for Intune. The Owner gets it from the Mobile app restriction menu in Organization settings, by choosing the option named Block unmanaged apps.